Connector permissions on Claude Enterprise custom roles affect only members whose role is set to "Custom." Members with the built-in User, Admin, or Owner role see every connector enabled for the organization, subject to the organization-wide tool policies set per connector. Owners and Admins always see every connector so that they can configure it, whatever any role's connector permissions say.